**Worked example: following a purchase with the Zip plugin for Claude**

Suppose an operations manager has connected Claude to her Zip account through the Zip plugin from the Claude Marketplace. Zip is a procurement platform, and the plugin answers procurement questions in plain language using her own data and her own Zip permissions.

**Step 1: request status.** She asks, "Where does my purchase request for monitors stand?" The plugin supports checking the status of purchase requests, so Claude can report who has approved the request and what is still pending.

**Step 2: her own queue.** Next she asks, "Is anything waiting on me?" Reviewing one's own pending approvals is a separate listed capability of the plugin.

**Step 3: the vendor's records.** She then wants the paperwork for a supplier. The plugin can look up vendors, agreements, purchase orders, invoices and credit memos in Zip. (A credit memo is a document that reduces an amount owed.) She might ask, "Find the agreement and the invoice for this vendor, and check for a credit memo."

**Tool names related to step 3.** A tool is a named operation that the plugin makes available to Claude. The listed tools include `get_agreement`, `get_invoice` and `get_credit_memo`, whose names match three of the record types above. Further document and transaction lookups on the list are `get_change_order`, `get_item_receipt`, `get_payout`, `get_cash_back`, `get_payment_terms` and `get_product`. Two more are named for attachments: `get_attachment` and `get_attachment_download_url`.

The manager phrases every question in ordinary words, and each step runs under the Zip permissions that she already holds.